For every product category it encounters, a second-hand marketplace's listing extractor builds a new description of the JSON it wants back from Claude, with different fields for bicycles, lamps, and guitars. Traffic is light, but 429 responses appear with the error code `schema_compilation_rate_limit_exceeded`.

This comes from structured outputs on the Claude API, where a request supplies a JSON output schema and the API compiles it. The code means the organization has used up its share of the time available for compiling those schemas.

There are two remedies: retry later, or send fewer different schemas. For the marketplace, the second could mean one shared schema for all listings, or a small fixed set, in place of a newly generated one per category.

The handler should check for this error code specifically, because other 429 `rate_limit_error` responses come from rate limits, spend caps, or ramp limits.